**Q: Three PDFs, want one. How does Anthropic's `pdf` skill merge files in Python?**

It uses pypdf with a single writer. The `pdf` skill in the anthropics/skills repository creates one `PdfWriter()`, the object that collects pages for the output file. It then opens each input file with `PdfReader` and passes every page to `writer.add_page(page)`. Once all inputs have been read, it opens the output file in `"wb"` mode and saves with `writer.write(output)`. The skill's example combines `doc1.pdf`, `doc2.pdf` and `doc3.pdf` into `merged.pdf`:

```python
from pypdf import PdfWriter, PdfReader

writer = PdfWriter()
for pdf_file in ["doc1.pdf", "doc2.pdf", "doc3.pdf"]:
    reader = PdfReader(pdf_file)
    for page in reader.pages:
        writer.add_page(page)

with open("merged.pdf", "wb") as output:
    writer.write(output)
```